**Auto mode permission checks in Claude Code 2.1.221**

Auto mode permission checks changed in two ways in Claude Code 2.1.221, released August 4, 2026. Their prompt-cache costs were reduced by reusing the cached conversation prefix across decisions. In addition, switching permission modes while a check is pending was made to reliably prompt the user instead of applying the stale result.